Preparing a target for an `org:admin` federation rule is a step that a federated workload on Claude Platform cannot finish alone. Workload Identity Federation (WIF) requires such a rule to point at a service account holding the admin role, yet a federated token may not assign that role to a new account or to an existing one, including one that holds it today. Someone with an interactive token from their own login, or working in the Claude Console, has to set `organization_role` to `admin`.